**Q: Same models, same API features. So Claude Code behaves identically on Claude Platform on AWS?**

Not entirely. Claude Platform on AWS, the Anthropic-operated Claude API with AWS authentication and AWS Marketplace billing, does match the direct Claude API in models, API features and release schedule. Claude Code is a separate layer on top, and some of its features are unavailable or work differently when it runs on Claude Platform on AWS. Before moving a team over, check the Claude Code features you rely on against two references: Claude Code's feature availability matrix and its list of features that need feature-flag fetching.